Grace directs an infrastructure group and has a skeptical team. They ask how they can judge whether Claude's diagnoses are any good without staking a real outage on them, and how long the trial should last.

Anthropic's On-Call Kit (anthropics/oncall-kit) starts in shadow mode. For the first stretch, Claude posts its diagnoses to a separate review channel while humans handle incidents exactly as before. That arrangement lets the team grade Claude without depending on it.

The trial has no set end date. The team graduates Claude from shadow when it clears the accuracy bar in `eval/replay.md`, not after a fixed number of weeks. Two weeks in shadow triggers a mandatory review of the alert-watch routine, but graduation isn't automatic at that point, and paging gets its own go/no-go decision afterward.